A furniture-assembly helper already has code that stitches together streamed text from the Messages API. Pointed at a Claude Managed Agents session with `event_deltas[]=agent.message`, it collects nothing, although events are visibly arriving.

Managed Agents live previews have their own wire format. The old code looks for `content_block_delta`, the Messages API name, while previews use the delta type `content_delta` inside an `event_delta` event:

```json
{"type": "event_delta", "event_id": "sevt_01abc...", "delta": {"type": "content_delta", "index": 0, "content": {"type": "text", "text": "Here is the summary"}}}
```

Here `event_id` names the `agent.message` being previewed, `delta.index` locates the fragment's content item, and `delta.content` is an object of type `text` whose `text` field is the new fragment. A Messages API accumulator therefore does not carry over unchanged. The rewritten one appends `delta.content.text` under `(event_id, delta.index)`.